Active developers, session counts and top commands across an organization are refreshed on a daily schedule for admins who track how Claude Code is being used. These figures appear in the usage tab, which Anthropic introduced on July 2, 2026 together with a companion value tab. Both Claude Code tabs sit in the admin console of Claude Enterprise.